Timing matters when you move an agent's files by hand in self-hosted Claude Managed Agents. In one setup, inputs go into the working directory, where the agent keeps its files, before the message is sent, and outputs are read there afterward; that is a worker that you start. In the other, inputs are staged in a directory mounted as the working directory, and outputs are gathered once the container has exited; that is a container started for each session.